An analytics team has an agent that launches a warehouse import, and the importer prints a status line every few seconds. The first version of the loop forwards each line to Claude as it appears, and the request count climbs quickly.

The team is using progress updates, part of async tools on the Claude Messages API. A progress update is a later `tool_result` with the original call's `tool_use_id` and `status: "running"`. Every update costs a request and a response from Claude, so one update per line multiplies the traffic. The fix is to collect whatever output arrives between requests and send it as one `tool_result` block. A message carries one result for each call, so the collected lines are joined with a line break between them, and the block takes the `status` of the newest output.